To route Claude Desktop's model inference through Claude Models on Google Cloud (Anthropic managed), an organization must be running Claude Desktop on third-party (3P), the arrangement in which it configures its own inference provider. The option exists from Claude Desktop version 19.9903.0. As the first step, the organization gives the `inferenceProvider` setting the value `anthropicGoogleCloud`.